Oskar, a hobbyist building a home-automation chatbot, knows his server can announce when its functions change but is unsure how to structure the code that reacts. The Model Context Protocol (MCP) architecture overview, version 2026-07-28, gives Python pseudo-code for this:

```python
# Pseudo-code for AI application notification handling
async def follow_tool_changes(client):
    async with client.listen(tools_list_changed=True) as sub:
        async for _event in sub:
            tools_response = await client.list_tools()
            app.update_available_tools(client, tools_response.tools)
            if app.conversation.is_active():
                app.conversation.notify_llm_of_new_capabilities()
```

It opens a listen subscription for tool list changes, re-lists the tools on each event, updates the application's registry, and notifies the LLM if a conversation is active. Being pseudo-code, it shows the shape of the loop; Oskar takes implementation details from his language's MCP SDK documentation. Events come only from servers that declared `"listChanged": true` in their tools capability, and delivery is best effort, so he also polls.